**Anything special about Go and Java auth for Claude on Google Cloud?**

*I've used the Python client for Claude Models on Google Cloud (Anthropic managed). Now I'm porting to Go and Java. Same credential behavior?*

Each has a difference. In Go, the token provider option, `TokenSource`, takes an `oauth2.TokenSource`, and the client caches the token until it expires. The general rule for other SDKs is that the client asks the provider on every request and leaves caching to you.

In Java, use `GoogleCloudBackend.fromEnv()` to read Application Default Credentials along with the environment variables for the client's settings:

* **Project:** `ANTHROPIC_GOOGLE_CLOUD_PROJECT`, then `GOOGLE_CLOUD_PROJECT`
* **Workspace ID:** `ANTHROPIC_GOOGLE_CLOUD_WORKSPACE_ID`
* **Location:** `ANTHROPIC_GOOGLE_CLOUD_LOCATION`
* **Base URL:** `ANTHROPIC_GOOGLE_CLOUD_BASE_URL`